A platform engineer notices that whenever a colleague adds a new integration to the shared pool, the team's research agent can immediately call it. He wants the agent to use only what he has approved.

Tool allow-listing, recommended in Anthropic's Zero Trust for AI Agents guide, solves this. He keeps an explicit list of permitted tools for each agent function and, following deny-by-default, rejects invocations of any unlisted tool. The form varies by agentic framework: some require tools to be handed to the agent explicitly, while others offer them as a resource pool. Either way, the guide says to control this on two fronts. The first is directly at the agent level, with allow/deny permissions. The second is outside the agent level, so the restriction still holds if the agent or its environment is compromised.